Before retrying a request that Claude refused, a developer can run through three checks. Does this refusal carry a credit token, given that conditions decide whether it has one? Does the retry match what it is required to match? How do the mode and platform in use handle the token? Together these checks outline what Claude Platform calls fallback credit redemption.